**Running Claude Code with no background tasks, no system reminders and only named MCP servers**

A Claude Code session that loads only the MCP servers passed on its command line, gives the model no system reminders and launches nothing in the background is what the `--bare` flag produced as of release 2.1.286 (September 30, 2026). One consequence affects long shell commands: once such a command hit its timeout, it ended there and did not continue as a background process. Any MCP server that the session needs has to be named on the command line along with `--bare`.